An architecture practice is moving its offices from one login system to another, one email domain at a time. Ingrid, who manages the project, wants a simple table showing each domain, what it used before and what it uses now for signing in to Claude.

The Claude Compliance API supplies those three columns. In the feed at `GET /v1/compliance/activities`, the `org_domain_sso_routing_updated` activity appears when a verified domain's single sign-on routing is saved or changed, and it carries these fields:

- `domain`: a string naming the verified domain whose routing changed.
- `previous_idp_connection_ids`: an optional array of the identity provider connections the domain routed to before.
- `idp_connection_ids`: an optional array of the connections it routes to after.

The IDs look like "idpc_01Ab..." and are ordered by when they were added to the domain. An empty array means no connection on that side of the change. Matching arrays mean that a save changed nothing, so Ingrid skips those rows.